**Which packages do I install to follow the Claude Cookbook notebook on image inputs, and what is each one for?**

Three Python packages, installed in one notebook cell. The tutorial "Getting started - how to pass images into Claude" (published March 3, 2024) begins with:

```python
%pip install anthropic httpx IPython
```

The `anthropic` package is the Anthropic Python SDK, which calls the Claude API. `httpx` is the library that downloads an image when you have only its URL. `IPython` supplies `IPython.display.Image`, which previews a picture inside the notebook, from either a file or a link:

```python
from IPython.display import Image
Image(filename="../images/sunset.jpeg")
Image(url=IMAGE_URL)
```

`IMAGE_URL` is a variable holding the image's web address. The notebook also imports `base64` to encode the images, and that module is not part of the install line.